A byte-identical shared prefix is what allows workers in a multi-agent design to reuse one another's Claude prompt cache entries. Without it, N parallel workers that each assemble a slightly different prompt over the same context write N separate entries and read none of them across workers. When input cost dominates, two layouts turn those writes into reads: fewer lanes running over that identical prefix, or one worker making N sequential passes.